Curious about how often Anthropic uses its access, a developer of a parcel-tracking chatbot starts sketching a custom logger for the Amazon S3 bucket that holds her workspace's data. Her AWS account already keeps a relevant record. The bucket is customer-owned storage under Enterprise Frontier Safeguards (EFS, in beta), and on Amazon S3 Anthropic reaches it through roles that the customer creates. Each time Anthropic assumes one of those roles, the account's logs record it, and Anthropic's calls appear in AWS CloudTrail. Instead of writing new code, she can look in CloudTrail for the roles she created for Anthropic. This record of role assumptions applies to Amazon S3 buckets; on Google Cloud Storage, access works through grants to Anthropic's accounts.